Before adding anything new to her team's AI setup, Ingrid, an IT administrator at an engineering firm, keeps an inventory of exactly which callable functions each add-on brings. A project manager has asked for Claude to work with the firm's project tracker, so she needs the precise names for her records.

The add-on in question is the Zoho Projects MCP connector in the Claude marketplace, which controls Zoho Projects data and task operations through MCP tools, the named functions an AI assistant can call. Its listing shows four of them:

```
ZohoMCP_executeTool
ZohoMCP_getFeatures
ZohoMCP_getSchema
ZohoMCP_listTools
```

All four names begin with the prefix `ZohoMCP_`. Ingrid records these four tools, along with the listing's statement that creating, updating, assigning and managing projects, tasks, milestones and time entries depends on the required permissions.